For Claude Science (beta) plugins in a HIPAA organization to look something up on UniProt or a similar research site, an Owner has to permit it. The permission has two consequences: Claude becomes able to send data to those sites, and the change isn't limited to Claude Science. The Owner grants it in **Organization settings > Capabilities** by accepting the notices for two toggles, **Allow network egress** and **Allow plugin-listed web requests**.